Tomasz, a freelance architect, has finished a proposal presentation in a chat, and now three people want it in different ways. The client asked for a file to read on a tablet, the contractor works in PowerPoint, and his business partner simply wants access to it. Tomasz also wants to adjust one slide himself.

He built the deck with the Beautiful.ai plugin, which is listed in the Claude marketplace and builds and edits presentations in the chat. Its listing names what can be done with a deck: "Export to PDF or PowerPoint, share, or open it in the editor." Those options match his list. A PDF export goes to the client and a PowerPoint export goes to the contractor. He can share the deck with his partner, and he can open it in the editor for his own change.